**Why Claude stops prompting once a Slack task starts**

A member who lets Claude work with their own email or calendar in a Slack channel won't see a fresh prompt for every tool call. In Claude Tag, approval happens at the task level: choosing **Allow** or **Allow with review** on the prompt lets the work begin with the member's personal connectors, the tools connected on their claude.ai account. From that point, what Claude does with any single tool in the thread follows that tool's own permission setting, not a per-tool question.